`public_claim` and `public_context` are two fields that the Clinical Trial Forecast skill's claim-extraction prompt requires for every claim taken from a forecast report. They restate the same checkable assertions so that they stand alone and nothing confidential leaves the project. They exist because the skill's claim checkers work from public sources and never see the report. In both fields the trial, the drug and every public fact keep their names and numbers exactly. The skill is part of Anthropic's anthropics/life-sciences repository.